**Risk register: one update to a Claude Tag Bundle's plugin list**

*Change:* add `plugin_01Mr2wP7sU3aJ8vX5cY6nS9t` to a Claude Tag Bundle that holds `plugin_01Hq3vX8kZcN2mB7pR4tY9wL`. A Bundle loads plugins into Claude's sessions in the Slack channels and workspaces where it's attached. The call uses the Python SDK and the beta Claude Tag API, which is open to Claude Enterprise organizations only.

```python
import anthropic

client = anthropic.Anthropic()

client.beta.organization.claude_tag.bundles.plugins.update(
    "capp_011CZkZjLP1cWxj5EtMmdgbq",
    plugin_ids=["plugin_01Hq3vX8kZcN2mB7pR4tY9wL", "plugin_01Mr2wP7sU3aJ8vX5cY6nS9t"],
)
```

**Risk 1: the existing plugin is lost.** The update overwrites the whole list, so a request with just the new ID would drop the current plugin. The call above names both.

**Risk 2: the list is stale.** A plugin that someone added in claude.ai after our last read is removed if the request omits it. We read the list again right before sending and adjust the IDs. We also check that the list isn't empty, since an empty list clears all of the Bundle's plugins.

**Risk 3: new code runs.** The added plugin's hooks and MCP servers execute in the sessions that use the Bundle.

**Risk 4: work is interrupted.** The update can end a session that's running in a channel using the Bundle and start a new session in its place. We tell the affected channels first.

**Risk 5: an accidental removal can't be reversed through the API.** Some removed plugins can't be added back by the API, such as one limited to a group of members. Organizations with restricted changes might be unable to restore any plugin, which raises the cost of risks 1 and 2.